Two figures from last month's real usage guide the first amounts for a shared team budget on a Claude Enterprise plan: the group's total spend and its top spender's spend. Analytics shows both once the members table is filtered to the group; summing gives the total, and sorting by spend puts the top spender first. Roughly tripling the top spender's figure gives the member monthly limit, so $310 leads to about $950. Roughly tripling the total gives the pooled group budget, a beta feature. Suggestions also appear automatically when an admin edits the group's limits.